**Repository skills need no setup on the agent**

Repository skills in Claude Managed Agents (beta `managed-agents-2026-04-01`) are skills found under `.claude/skills/` in a GitHub repository that a session mounts. They come with the repository, not with the agent definition. Three chores therefore don't apply to them: there is nothing to upload, the agent needs no `skills` field, and no skill versions have to be tracked. This holds on Anthropic-hosted `anthropic_cloud` environments only, since self-hosted sandboxes don't clone GitHub repositories.